# Scan versus attack surface analysis in the Claude Security plugin

The Claude Security plugin for Claude Code offers both a scan and an attack surface analysis. They share some machinery but have different purposes.

| Question | Scan | Attack surface analysis |
| --- | --- | --- |
| Does it hunt for vulnerabilities? | Yes | No, so it cannot stand in for a scan |
| Where does it run? | In the user's Claude Code session | In the same session, under the same trust model |
| How are patches produced? | Confirmed findings can be turned into suggested fixes on request | It writes its own patches; "Suggest patches" does not accept its folder |

**Method.** The analysis takes its approach from Anthropic's research post "Using Claude to reduce the attack surface of code". It carries that approach out by reading, and skips the checks in the method that build and run code.

**Limits on the agents.** Agents in an analysis are instructed to read the code, to build, install and run none of it, and to make no network call. Nothing enforces these instructions as a boundary. The skill pre-approves reading any file, but no write and no command.

**Output.** An analysis writes the same report files as a scan, into `CLAUDE-SECURITY-<timestamp>/` under the folder where Claude Code was started, and gives each stage a folder with its report, full lists and evidence. `CLAUDE-SECURITY-RESULTS.md` is the file to read: it states `verified` or `unverified`, explains an `unverified` result, and reports in its Coverage section what each stage left out. Patches sit in `attack-surface-patches/`, where `PATCHES.md` records which are ready, which were set aside and why, and which may clash.